Balyasny Asset Management's Chief Economist configured an agent workflow for a recurring central-bank analysis. According to the firm's Chief AI Officer, Charlie Flanagan, in an interview Anthropic published on September 17, 2026, the workflow reduces the analysis from roughly two days to approximately 30 minutes. The economist retains review and judgment over the work.